An automated test for a vineyard's cellar assistant asserts that a short remark such as "Next, I'll check the supplier" always shows up as ordinary text ahead of a lookup. The developer wants to know whether that assertion is safe.

It is too strict. On the Claude API, with claude-opus-5-6 and adaptive thinking, a note that Claude writes before a tool call appears as a text block, or as thinking when the note is a progress update. The test should accept either form. With the Python SDK and `thinking={"type": "adaptive", "display": "summarized"}`, it can collect both:

```python
notes = []
for block in response.content:
    match block.type:
        case "thinking" if block.thinking:
            notes.append(block.thinking)
        case "text":
            notes.append(block.text)
```

This list also picks up Claude's regular reasoning, since that arrives in thinking blocks too. The lookup itself sits separately, in the `tool_use` block that ends the response.